**Q: What kinds of change can a memory version record in Anthropic's beta API?**

Three kinds. In Anthropic's beta API for memory stores, the type `BetaManagedAgentsMemoryVersionOperation` states what kind of change a memory version records, and it takes one of three string values:

```
BetaManagedAgentsMemoryVersionOperation = "created" or "modified" or "deleted"
```

A memory version is the record that each change to a memory adds. The value `"created"` marks a memory's creation, `"modified"` marks a change to an existing memory, and `"deleted"` marks its deletion. Code that branches on the operation has these three lowercase strings to match.